**The Messages API tool loop, counted in requests**

A Messages API tool loop is the exchange of requests and responses between an application and Claude when a tool is called. In Anthropic's example of this loop on Claude Platform, a single tool call takes two requests and produces two responses. The example, titled "Reading the requests of a Messages API tool loop," belongs to the thinking examples and goes through those requests and responses field by field.